**Do I have to write handlers for built-in and MCP tools too?**

*New to Claude Managed Agents (beta), Python SDK. My agent has one custom tool, an MCP server and the built-in tools. How many of those does my client code execute?*

Only the custom one. Anthropic's reference custom tool loop (Python 3.11+, `anthropic` 2.19.0+) tracks three kinds of call, but it runs code only for `agent.custom_tool_use`. For `agent.tool_use` (built-in) and `agent.mcp_tool_use` (MCP), its single job is to ask for approval when the call's permission state is `ask`. The order of its checks shows this:

```python
if state == "ask":
    return confirm
if call.type != "agent.custom_tool_use" or state in ("deny", "closed"):
    return None
if state == "allow":
    return run
```

Here `confirm` prompts the user and sends the decision, and `run` executes your tool. An allowed built-in or MCP call returns `None`, so the client does nothing with it.